Only the calls that your own code ran get an answer when a Claude Messages API response mixes client tool calls with a waiting server tool call such as web search. After the earlier messages, echo the response's `content` untouched in an `assistant` message, and keep the `tools` array identical so the server tool stays defined. Unless the Resumable Messages beta is enabled, which has its own procedure, the user message that follows contains one `tool_result` block per client `tool_use` block and nothing else:

```json
{
  "role": "user",
  "content": [
    {
      "type": "tool_result",
      "tool_use_id": "toolu_01PjgRJLbXrXEMZwDNYLnBqk",
      "content": "Linux demo-host 6.8.0-52-generic x86_64 GNU/Linux"
    }
  ]
}
```